While hunting for duplicate Claude Code installations, you need to tell which listed binaries come from the native installer. Besides the program in `.local/bin`, one more location belongs to it. In `where.exe claude` output on Windows, that entry ends in `.local\share\claude\bin\claude.exe`. In `which -a claude` output on macOS and Linux, it ends in `.local/share/claude/bin/claude`. Either one is a piece of the native install, which is the installation recommended for keeping.